`response.stop_reason` decides whether the Python SDK batching loop for Claude Fable 5.1 continues. Before checking it, the loop stores the assistant turn exactly as returned, thinking blocks included:

```python
messages.append({"role": "assistant", "content": response.content})
if response.stop_reason != "tool_use":
    break
# ... build tool_results from the tool_use blocks ...
messages.append({"role": "user", "content": tool_results})
messages.append(
    {"role": "system", "content": BATCH_NUDGE, "clear_at": "next_user_message"}
)
```

The user turn holds only tool results. `BATCH_NUDGE` is the sentence asking the model to request independent tool calls in one response, sent as a turn-scoped system message (beta header `mid-conversation-system-clear-at-2026-08-21`).